**Writing down what a finished piece must contain**

Ms. Okafor teaches eighth-grade English and wants Claude to produce a model story about a character who discovers a hidden talent. It has to fit on a handout, show the talent in action and give students a second character to discuss.

Her requirements are all properties of the finished text, so quality guidelines fit. These are a list in the prompt naming the qualities Claude's output should have. Claude Academy's Claude with Amazon Bedrock course shows three kinds of attributes that they control:

- Length constraints, such as "keep under 1,000 words"
- Structural requirements, such as "include a clear action that reveals the character's talent"
- Content specifications, such as "include at least one supporting character"

Ms. Okafor writes her story request first and places those three quoted lines beneath it as a numbered list of guidelines.